Four kinds of settings can win over the Google Cloud configuration of the `ant` CLI when it targets Claude Models on Google Cloud (Anthropic managed): an API key, an authentication token, a configuration profile, and Anthropic's federation variables. Leave the competing ones unset before running a command. To verify the result, run `ant auth status`, adding the same `--google-cloud-project` and `--google-cloud-workspace-id` flags if that is how you configured it, and look for `(active)` on the row labeled `Google Cloud`.